Amara, a developer living in Nairobi, could not travel to California for Anthropic's day for independent builders. She hoped to follow along online as it happened, or at least catch the talks later.

Watching live was not an option. Anthropic said that Code with Claude: Extended San Francisco, on May 7, 2026, would not be livestreamed. It also said that the sessions would be recorded and made publicly available after the event. For a remote developer like Amara, the route Anthropic described was to wait until the event had ended and then watch the recordings, which were to be open to the public rather than limited to attendees.